**When a draft comes back thinner than expected**

Marisol runs a small bakery and asked Claude for a staff handbook covering opening duties, food storage and closing routines. The reply was three short paragraphs that barely touched storage and skipped closing altogether. Her first instinct was to fill in the gaps herself late at night.

Anthropic's advice for this symptom points at the request itself. If Claude's responses are too brief or only partially complete, the person should consider retooling their prompts, which means reworking the message they send to Claude. For Marisol, that meant looking again at her one-line request for "a handbook" and rewriting it before trying again. Her revised prompt listed the three topics by name and described the kind of employee who would read the result.